To tag application logs with the `msg_...` identifier of a streamed Claude API reply, a raw HTTP client needs to know which Server-Sent Event (SSE) contains it. The `id` is not a top-level field of the payload. It is nested, along with `"type":"message"`, in an object named `message`:

```
data: {"type":"message_start","message":{"id":"msg_...","type":"message",...}}
```

That payload belongs to `message_start`, the event that carries message metadata and fires once at the beginning of the stream.